# How to Ask for More Time, or a Reversal, on an MCP Deprecation

Use these steps when you rely on a Deprecated feature of the Model Context Protocol (MCP) core specification and want its timeline extended or the feature returned to Active.

1. **Confirm that you can propose it.** Any contributor may propose an extension or a restoration, just as any contributor may propose a new deprecation.

2. **Check how much time remains.** Core Maintainers can take a Deprecated feature out during release preparation, but only after its minimum deprecation window has run out. That window is the period, normally twelve months or more, during which the feature must remain Deprecated.

3. **Write a Specification Enhancement Proposal (SEP).** Every change to a feature's original deprecation or removal needs one, whether it lengthens the timeline, shortens it (expedited removal) or restores the feature. A restoration SEP supersedes the deprecation SEP and documents the changed circumstances.

4. **Get a sponsor.** A contributor's proposal goes through a SEP with a sponsor.

5. **Wait for the decision.** Core Maintainers approve or decline under the MCP governance decision process, and a Lead Maintainer veto can override their approval.

| Role | Part in the MCP feature lifecycle |
| - | - |
| Any contributor | Proposes a deprecation, extension or restoration in a sponsored SEP |
| Core Maintainers | Approve deprecations, removal timing, extensions, restorations and expedited removals |
| Lead Maintainer | Holds a veto over those approvals |

If a restored feature is deprecated again later, its minimum window is measured afresh from the revision in which the new deprecation takes effect.